Falling back to the legacy `initialize` handshake is only part of talking to an older Streamable HTTP peer. A Model Context Protocol (MCP) client or server on revision 2026-07-28 that must work with such a counterpart also implements the transport behavior defined in the revision that counterpart uses, in addition to the version-negotiation fallback. Those revisions had mechanisms such as `Mcp-Session-Id` sessions that 2026-07-28 lacks. The versions concerned are `2025-03-26` through `2025-11-25`.